# Network hosts that Claude Desktop depends on

Claude Desktop, the app whose Code tab runs Claude Code with a graphical interface, fetches its application code and user content from Anthropic CDN hosts. A company firewall in front of it therefore has to let these names through:

```text
anthropic.com
*.anthropic.com
claude.ai
*.claude.ai
claude.com
*.claude.com
claude.app
*.claude.app
*.claudeusercontent.com
*.claudemcpcontent.com
```

Apart from voice call audio, the app's traffic is HTTPS on port 443. The exception is a custom port that you configure yourself for OTLP, an LLM gateway, or an MCP server.

Anthropic's hosts are not the whole picture, because two browser checks come from third parties. The hCaptcha check at sign-in uses `hcaptcha.com` and `*.hcaptcha.com`; when they are blocked, sign-in can fail with the message "couldn't verify your browser". The Cloudflare checks that claude.ai can show before a page loads, the sign-in page among them, use `challenges.cloudflare.com`, and blocking that host leaves the check unfinished. Artifacts can also pull fonts and JavaScript libraries from third-party hosts.

One host needs attention to its route as well as its name when the organization has IP allowlisting enabled for Claude. Send `bridge.claudeusercontent.com` out through the same proxy egress that carries `claude.ai` and `api.anthropic.com`. Where that routing isn't possible, the egress address that the proxy uses for this host can go on the organization's IP allowlist, provided the address is dedicated to the organization. A shared proxy egress range is unsuitable, since allowlisting it also admits the proxy vendor's other customers.